**I see a `cmek` field in my profile's Google data controls. Is that a key Anthropic holds for us?**

It is the end customer's key. `cmek` is the customer-managed encryption key control in Google-managed data controls, the beta Claude API settings for Claude on Google Cloud's Agent Platform. It describes the key in the end customer's Google Cloud KMS that is set for each region. Check its `type` to learn which of two forms you received:

- `"disabled"` (`BetaGoogleManagedCMEKDisabled`): the control is off and has no keys.
- `"enabled"` (`BetaGoogleManagedCMEKEnabled`): the control is on and has a key for at least one region.

An `enabled` control does not imply a key in every region, since a single region with a key is enough.